`docker volume ls` with a label filter shows the `/workspace` volumes of sessions in a Docker Compose deployment of self-hosted Claude Managed Agents:

```bash
docker volume ls --filter label=cma-server.workspace=true
```

Every volume in the result follows the pattern `<project>-ws-<session-id>`, so the name tells you both the project and the session. For a volume's creation time, run `docker volume inspect <name>`. That time is useful in a database restore, where sessions created since the backup can lose their files.